**Azure DevOps and AWS CodeCommit repositories in Cowork**

Azure DevOps and AWS CodeCommit repositories should be accessed with `https://` URLs, not SSH remotes, in Cowork tasks. The reason is a change that starts January 4, 2027: the shell commands that Claude runs in a task's virtual machine might not connect to servers with outdated encryption, meaning servers that support only finite field Diffie-Hellman key exchange or DSA keys.